**Q: I just finished the client code in the Claude Academy "Claude with Amazon Bedrock" project. Can I check that it reaches my MCP server without starting the whole app?**

Yes. The Python client file, `mcp_client.py`, includes a simple test harness at the bottom, and you can run the file directly:

```bash
uv run mcp_client.py
```

The harness connects to your Model Context Protocol (MCP) server and prints the available tools. The output should show your tool definitions, including each tool's name, description and input schema. Seeing those definitions confirms that the client can connect to the server and list its tools.